**Next to `Model` and `MaxTokens`?**

*Terse one: Claude Messages request, C# SDK, want high effort. Same level as `Model` and `MaxTokens`? String or enum?*

One level deeper, and the enum works directly. Effort is not a top-level property of `MessageCreateParams`. It lives inside `OutputConfig`:

```csharp
var parameters = new MessageCreateParams {
    Model = "claude-opus-5-6",
    MaxTokens = 16000,
    OutputConfig = new OutputConfig { Effort = Effort.High },
    Messages = [new UserMessageParam { Content = "Hello" }],
};
```

The type involved is `ApiEnum<string, Effort>`, which has an implicit conversion from the `Effort` enum. That conversion is why `Effort.High` can be assigned as it stands, with no wrapper object and no cast.